**We attached our own encryption key to a busy Claude workspace. That's instant, right? And what was encrypting our data before?**

Expect a delay. A customer-managed key (CMEK) is an encryption key that lives in your own key management service and encrypts your data. On a workspace that is already serving traffic, it can take up to a day to take effect, so allow for that day in any Enterprise Frontier Safeguards (EFS, in beta) or Enterprise Data Controls rollout before you treat the key as active. As for the earlier period: whenever you haven't attached a key of your own, Anthropic encrypts your data with its own key, called the Anthropic-managed key. Attaching a customer-managed key is permanent and turns off some features.